**Case study: one travel app, two Claude features, two eligibility rules**

A travel company offers Enterprise Frontier Safeguards (EFS) on Claude Platform, and its app uses Claude in two places. In the bookings helper, travelers ask about their reservations, and the product enforces that they receive only answers about their own bookings. In the general chat, travelers type any request and read whatever Claude writes.

Each offering in a product is classified separately as promptable (open-ended instructions and open-ended output) or non-promptable (one or both reliably limited). Both features accept typed requests, so the output decides the result. The test is whether end customers, meaning the company's own customers, can get back whatever they ask for.

- **Bookings helper:** Output is confined to what the product allows, so it is limited and the helper is non-promptable.
- **General chat:** Travelers can get code, essays, or almost anything else, so the output is open-ended and the chat is promptable. Sharing an app with the helper doesn't alter that.

The eligibility rules then differ. In the helper, the product determines what Claude can be used for. With EFS on Claude Platform, the company can serve every end customer of the helper, and eligibility is required only of those who store their own safety data and review their own Safety Cases.

In the chat, end customers have something near general API access and choose the use themselves. Each one must be eligible for EFS at the time the company first serves them with EFS, and eligibility for zero data retention (ZDR) follows the same rule. End customers who aren't eligible can still be served with standard data retention and human review.